A game designer installed Claude Code on her Mac with Homebrew, and her studio partner installed it on Windows with WinGet. Both forget to upgrade for weeks at a time and would like the tool to handle that chore.

Claude Code 2.1.129 added an environment variable for these two installation types:

```
CLAUDE_CODE_PACKAGE_MANAGER_AUTO_UPDATE
```

When it is set on a Homebrew or WinGet installation, Claude Code runs the upgrade command in the background and then prompts the user to restart. The condition matters, since the behavior is tied to those two package managers, and both designers meet it. Each sets the variable on their own machine. From then on, their part of an upgrade is to respond to the restart prompt when Claude Code shows it.